**Claude Design analytics and audit logs**

Claude Design usage analytics, for Team and Enterprise plans, report on claude.ai/design only, which is the standalone Claude Design app. Designs that users make in conversations or in the Artifacts tab aren't counted in them. Audit logs aren't supported for standalone Claude Design.